**Refused URLs and costlier fetches after upgrading to Managed Agents 0.20.0**

An agent that could fetch a URL from its system prompt on self-hosted Claude Managed Agents 0.18.0 can see that fetch refused on 0.20.0. The fix is to deliver the URL in a user message. You may also notice higher charges from your inference provider for agents that fetch pages, since one additional model request now accompanies each fetch. Both effects trace to the `web_fetch` tool, which in 0.20.0 accepts URLs from certain sources only and makes that billed extra request on every call.